**How `output.docx` gets produced from `unpacked_dir/`**

The file `output.docx` appears late in the procedure, written by `python ooxml/scripts/pack.py unpacked_dir/ output.docx`. Before that command may run, the edits made to `word/document.xml` have to pass `python ooxml/scripts/validate.py unpacked_dir/`, with fixes and reruns until they do. Packing is not the end either, because the rebuilt document is then tested as the last step. This sequence is the example DOCX editing workflow for an Agent Skill on Claude Platform, headed "Document editing process".